One customer of a transit-planning tool runs it in AWS GovCloud, where it calls Claude on Amazon Bedrock to draft long route studies. The vendor has just added pause-and-continue for cut-off drafts in its other deployments and wonders whether switching the GovCloud one to Amazon Bedrock (bedrock-runtime) would unlock it.

The capability is Resumable Messages, a beta (header `resumption-2026-10-08`) in which the API pauses a long turn and returns a resumption token that a later request uses to continue. It isn't available in AWS GovCloud on Amazon Bedrock, and it isn't available there on Amazon Bedrock (bedrock-runtime) either, so the switch gains nothing. The vendor should leave the feature out of the GovCloud deployment. Outside GovCloud, both Bedrock offerings have the beta for their listed models, with bedrock-runtime limited to InvokeModel rather than Converse.